A credit card or identity saved in 1Password cannot be filled for Claude through this integration, nor can any other item type apart from logins and one-time codes (TOTP). A task that needs a stored login and its one-time code is covered. These are the item limits of 1Password for Claude, a beta for paid plans on Claude Desktop for macOS that requires Claude in Chrome.